`addListener` is the Zoom Video SDK for Windows method that registers a delegate, an object whose methods receive the SDK's callbacks. The Session Join Pattern example in the partner-built Zoom plugin for Claude says this call must come before `joinSession`. In its code, `g_sdk` is the `IZoomVideoSDK` pointer, `MyDelegate` is a class derived from `IZoomVideoSDKDelegate`, and `context` is the session context:

```cpp
// CORRECT
g_sdk->addListener(new MyDelegate());
g_sdk->joinSession(context);
```

If the two lines are swapped, the listener arrives too late and callbacks will be missed.